**We're about to roll out a newer Claude Desktop to a fleet behind a private CA. How can I tell in advance whether our certificates will still be accepted?**

From version 19.28495.1, the agent (the Claude Code engine that runs sessions) in Claude Desktop on 3P (third-party inference) can refuse unsuitable private certificates, so check before devices update. For each private root and intermediate certificate in the chain, save that one certificate by itself in PEM format as `corp-ca.pem` and run:

```bash
openssl x509 -in corp-ca.pem -noout -text
```

The certificate keeps working if the output shows `CA:TRUE` and any extended key usage includes `TLS Web Server Authentication`. With any other output, update a single device first and see whether its sessions fail with `INVALID_PURPOSE`.